Dynamic workflows are a Claude Code feature that Anthropic announced in its Claude changelog on May 28, 2026. The entry carried the Beta label and described the feature as a research preview. At announcement, three plans had access: Max, Team, and Enterprise. The headline of the entry read "Dynamic workflows let Claude Code run hundreds of subagents," and it was filed under the Engineering department.